**What decides which details survive a summary**

Shrinking a long agent conversation into a short summary means that some information is left behind, and the prompt given to the summarizer decides which. A builder can rely on the default prompt or write a custom one to steer what is retained. This is how compaction behaves on the Claude API, and it is why compaction counts as lossy in a controlled way. Tool-result clearing differs, being lossless whenever the tool can be called again.